A token fetched with the `oauth2` crate's `exchange_client_credentials()` has a secret and may have a lifetime. To hand it to the beta Anthropic Rust SDK from the async function passed to `ClientBuilder`'s `credentials()`, wrap the secret and add the lifetime only if one is present. The wrapper type is `AccessToken`, imported from `anthropic::credentials`. In this excerpt from such a function, `token` is the OAuth token response:

```rust
let access_token = AccessToken::new(token.access_token().secret());
anyhow::Ok(match token.expires_in() {
    Some(lifetime) => access_token.expires_in(lifetime),
    None => access_token,
})
```